**If I remove a channel from Claude Tag, won't that wipe the channel and its history in Slack too? That's why I've been avoiding it.**

It won't. The Remove Slack Channel endpoint in the Claude API (beta, `DELETE /v1/organizations/claude_tag/slack_channels/{id}`) leaves the channel in Slack as it was, and the messages in it are unchanged.

What gets deleted is Claude Tag's own data for that channel: stored settings, Bundle Targets, sessions and transcripts, memory, routines and the artifacts published from the channel. That Claude Tag data can't be restored, so some caution is reasonable, but the Slack channel and its message history are not what is at risk.